Lena's cleaning company gets a steady flow of leads, and nearly all of them come from one move-out cleaning ad. She is pleased with it, but her bookkeeper asks what would happen if that ad stopped.

The diagnostics reference of the ad-manager skill in Anthropic's Small Business plugin names this signal "One campaign carrying the account." The check is to work out what share of results comes from the top campaign. Above 70% means the account is fragile, because one policy flag or audience burnout takes the whole thing down.

The arithmetic is a single division. If Lena received 40 leads last month and 32 came from the move-out campaign, its share is 80%, which is over the line. At 26 of 40, the share would be 65% and under it. The campaign can be performing well while the account as a whole still counts as fragile.